**Refusals, repository errors and event filters in Managed Agents sessions**

Filtering a Managed Agents events list by event type got typed values on 2026-09-28, in release 0.129.0 of the Anthropic TypeScript SDK. Two days later, release 0.130.0 (2026-09-30) covered two more cases. Session errors received error types for repositories, and the idle events of a session received a stop reason for refusals plus a field named `stop_details`.